**I always thought Anthropic API keys live on no matter what happens to the person who made them. Is that true of Claude Code keys too?**

No. The key that Claude Code mints when someone signs in with a Claude Console account is a per-user key, and it depends on that person's membership. It stops working if the owner is removed from the Claude Code workspace, and it also stops if the owner is removed from the Claude Platform organization. The behavior you remember belongs to workspace keys, which don't stop working when their owner is removed. So when Priya moves off the team and an admin removes her, her Claude Code key goes dead while a workspace key she created does not.